**Our nightly jobs all run under one engineer's identity on Claude Platform. Is there a machine identity we can use instead, and can I script its creation?**

Yes. What you want is a service account, a non-human identity with an ID of the form `svac_...`. Two kinds of credential act as a service account: service account keys and Workload Identity Federation (WIF) tokens. The Claude Admin API has endpoints to create and manage these accounts.

Plan for the credential before you write the script. The service-account endpoints take only an access token with the `org:admin` scope, sent in the `authorization: Bearer` header. A Console Admin API key (`sk-ant-admin...`) isn't accepted there. The federation-issuer and federation-rule endpoints have the same restriction. A user needs the admin role to obtain an `org:admin` token.